For API users who want model output generated much faster and accept paying premium prices for it, Anthropic offers a research preview built around that trade. As of May 12, 2026, it ran on Claude Opus 4.6 and Claude Opus 4.7. Anthropic calls this feature fast mode.